A client watching a Claude Managed Agents (beta) session may see a thread appear with `session.thread_created`, start with `session.thread_status_running`, and deliver guidance to the primary thread in `agent.thread_message_received`. Next the thread reports `session.thread_status_idle` with `stop_reason: end_turn`, and finally `session.thread_status_terminated`. That sequence is the typical event order of an advisor consultation.